The Skills Extension proposal for the Model Context Protocol (MCP), SEP-2640 (created 2026-04-23, Final status), gave fragmented distribution as one of its motivations. At the time, MCP had no conventional way to ship skill content alongside the tools it describes. A server and the skill that teaches an agent to use it were therefore versioned, discovered, and installed separately. Someone installing the server from a registry received no signal that a companion skill existed.